Before wiring an AI helper into a museum's exhibit-catalog tool, a backend developer draws a whiteboard of everything that must happen after a curator types a request: a machine to work on, a decision about what to run, the running itself, progress reports and a finish signal. She assumes each box is a service she must write.

Claude Managed Agents (beta, header `managed-agents-2026-04-01`) covers all five boxes. A session is a running agent instance within an environment. Once her application sends it a user event, the platform proceeds in this order:

1. It provisions a sandbox, built according to the environment configuration.
2. It runs the agent loop, in which Claude (the agent's model, such as `claude-opus-5-6`) selects tools based on the message.
3. It runs tools.
4. It streams events back in real time.
5. It goes idle, emitting `session.status_idle` when no work remains.